# Briefing for Technology Leads at Large Nonprofits: Claude for Nonprofits

**The offering.** Anthropic says that Claude for Nonprofits goes beyond discounted access to Claude. It presents the program as the same frontier AI that the world's largest organizations run, built with nonprofits and set up for how they work. Nonprofit pricing comes together with skills and plugins for work like fundraising, marketing and hiring, plus free training and a network of partners.

**The plan for scale.** Organizations operating at scale are the audience for the Enterprise plan. It contains everything in the Team plan, which is the plan for purchases of 2 to 150 seats, and adds:

- more usage, although usage limits still apply
- an enhanced context window
- the Compliance API, for observability and monitoring
- System for Cross-domain Identity Management (SCIM)
- custom data retention controls

**Security and compliance.** Advanced permissions in Claude for Nonprofits plans help an organization control who can access data, and Anthropic states that the plans include enterprise-grade security. They can be configured to meet compliance needs under SOC 2 Type II, ISO 27001, ISO 42001 and CSA Star. Further information is published at trust.anthropic.com.

**Building with Claude.** Nonprofits that have data and tech teams can apply Claude Code, a coding tool, to cleaning up datasets, updating older systems or building dashboards. Developers at Code the Dream and Direct Relief use it, according to Anthropic. The Claude Platform supports building new tools and services, for example a curriculum coach for teachers or round-the-clock support for patients.